**Q: Am I right that the NIH/FDA template in the clinical-trial-protocol skill wants demographics thought through at the planning stage, not later?**

Yes. The NIH/FDA protocol template in the clinical-trial-protocol skill (Anthropic's anthropics/healthcare repository) points to continuing challenges in achieving clinically relevant demographic inclusion in clinical trials, and says to focus on clinically relevant potential participants at the earliest stages of protocol development. It calls it essential that population characteristics be considered during trial planning, for two reasons: so the trial can adequately meet its objectives, and so it provides evidence for the total population that will potentially use the study intervention. Its examples of such groups are elderly and pediatric populations, women, and minorities.